Every Monday, team lead Aaliyah wants to know which people in her database look ready to move, so that she can decide whom to follow up with first.

The BoldTrail plugin for Claude answers this by showing who is showing buying or selling intent. The signals it covers are hot leads, new registrations, property views, questions, and showing or valuation requests. Aaliyah signs in with her BoldTrail account and asks Claude in plain language, for example who has registered recently or who has requested a showing or a valuation. The answer draws only on the contacts and records associated with her BoldTrail account and role. From there she can ask Claude to open a contact's full profile and timeline before she reaches out.